**Q: A colleague told me persona descriptions for Claude should be one line, since extra backstory is wasted text. I've got a whole page on my character's history and verbal habits. Cut it?**

Keep the substance of it. Anthropic's advice for setting up a character is to provide detailed information about the personality, the background, and any specific traits or quirks. That detail helps the model better emulate the character's traits and generalize them.

So if your character is a retired ship's navigator who answers patiently and reaches for nautical comparisons, write down all three kinds of information: the patience is personality, the career is background, and the comparisons are a quirk. Include this material when you define the role in the system prompt, which is the place to establish Claude's role and personality for a role-based application.